Claude Fable 5.2 received 886 prompt cache keep-alive requests (`max_tokens: 0` calls that refresh a 5-minute cache) across Anthropic's triage schedules, and the test client timed out on 3. All 3 fell in sessions with 45-minute pauses. Each time the cache expired, and the following keep-alive request wrote the prefix again. With the two affected sessions included, the keep-alive setting averaged $0.73 USD per session, which is $0.20 USD more than the 1-hour cache.